# Design note: a read-only organization dashboard on the Anthropic TypeScript SDK

The dashboard displays organization data and changes nothing, so it uses only GET methods under `client.organization` in the Anthropic TypeScript SDK. Each `list` method below is called as `list({ ...params })`, where `{ ...params }` is the parameters object.

**Activity panel.** Summaries come from `client.organization.analytics.summaries.list` (GET /v1/organizations/analytics/summaries), typed `AnalyticsSingleDayActivitySummariesPageCursor`. User activity comes from `client.organization.analytics.users.list` (GET /v1/organizations/analytics/users), typed `AnalyticsUserActivitiesPageCursor`.

**Feature panel.** Four tabs each map to one method on `client.organization.analytics`, with a path under /v1/organizations/analytics:

- The connectors tab calls `connectors.list` on /connectors and receives `AnalyticsConnectorActivitiesPageCursor`.
- The plugins tab calls `plugins.list` on /plugins and receives `AnalyticsPluginActivitiesPageCursor`.
- The skills tab calls `skills.list` on /skills and receives `AnalyticsSkillActivitiesPageCursor`.
- The artifacts tab calls `artifacts.list` on /artifacts and receives `AnalyticsArtifactActivitiesPageCursor`.

**Spend panel.** `client.organization.spendLimits.effective.list` supplies the effective spend limits from GET /v1/organizations/spend_limits/effective, and its return type is `SpendSummariesPageCursor`. A table of increase requests is filled by `client.organization.spendLimits.increaseRequests.list` (GET /v1/organizations/spend_limit_increase_requests), which returns `SpendLimitIncreaseRequestsPageCursor`. The detail view calls `increaseRequests.retrieve(spendLimitIncreaseRequestID)`, a GET on /v1/organizations/spend_limit_increase_requests/{spend_limit_increase_request_id}, and renders the resulting `SpendLimitIncreaseRequest`. Both spend resources hang off `spendLimits` in the SDK, although their URL paths begin differently.

**Groups panel.** RBAC (role-based access control) groups are shown with `client.organization.rbacGroups.list` (GET /v1/organizations/rbac_groups), which returns `RBACGroupsPageCursor`. The dashboard omits `client.organization.rbacGroups.create({ ...params })`, since that method POSTs to the same path to make a new group and returns an `RBACGroup`.